**Q: I can't find RSS feeds for HIPAA enforcement news or for export control updates. What are the workarounds?**

The reg-feed-watcher source catalog in Anthropic's claude-for-legal repository, with URLs verified as of May 2026, couldn't locate them either.

For HHS OCR, which publishes HIPAA enforcement, settlements and guidance, the catalog found no direct RSS. It notes that the HHS-wide press-release feed at `hhs.gov/rss` covers OCR. The OCR newsroom is an HTML page at `https://www.hhs.gov/ocr/newsroom/index.html`.

For Commerce's BIS, which publishes export control updates, the Entity List and final rules, it found no public RSS. The cleanest list is the Federal Register notices index at `bis.gov/regulations/federal-register-notices`.